A newly hired site reliability engineer has two puzzles in his first week. One large repository has files that import each other in ways he can't follow, and a separate fleet of small services passes messages through queues.

Two example topics in the code-map template of Anthropic's Playground plugin fit these cases. The template guides interactive architecture diagrams in a single HTML file, where components are nodes joined by connections.

For the repository, the codebase architecture explorer shows modules, imports and data flow. For the fleet, the microservices map shows services, queues, databases and API gateways.

The choice depends on what he is studying: modules inside one codebase point to the first topic, and services with their queues, databases and gateways point to the second. In either diagram he can click a node to leave a comment, which becomes part of the generated prompt.